`--health-port <port>` chooses the port on which the Claude Code self-hosted runner listens for `/healthz` and `/metrics` requests. The default is `8080`, and a value of `0` disables the listener. `SELF_HOSTED_RUNNER_HEALTH_PORT` is the equivalent environment variable, overridden by the flag when both are present. The runner executes Claude Code cloud sessions on your hosts within self-hosted environments, which are in public beta on Team and Enterprise plans.

```bash
claude self-hosted-runner --environment-secret-file /etc/runner/secret \
  --health-port 9090
```